Ravi has just linked Claude to his yoga studio's email platform and is staring at an empty chat box. He knows that attendance has thinned and that his messages could do more, but he isn't sure what a good first request looks like.

The Customer.io connector's listing in the Claude marketplace suggests four prompts to try. "Analyze last month's welcome automation performance" looks back at a campaign. "Build a segment of users inactive for 90 days" creates an audience from a plain-English definition. "Draft a re-engagement email and QA it" asks Claude to write a message and check it. "Why did deliveries drop this week?" asks for a diagnosis. Ravi could start with the 90-day segment to find lapsed students and follow with the re-engagement email.